`claims.sub` in an Anthropic federation rule for Google Cloud should hold the Google service account's full numeric unique ID, which makes the rule match the token's `sub` claim exactly. The rule governs which Google identity tokens can be exchanged for Claude API access tokens through Workload Identity Federation. Never use `subject_prefix` for Google tokens. The relevant fragment of the rule's JSON looks like this:

```json
{
  "match": {
    "claims": {
      "sub": "104892101234567890123"
    }
  }
}
```